### A writing assistant that never needs a "new chat" button

*I want novelists to stay in one conversation for weeks. A summary of older material is fine. How do I wire that up in Python?*

Use threshold compaction, a beta Messages API feature that summarizes older context when input tokens reach a trigger. Send every turn like this:

```python
messages.append({"role": "user", "content": user_message})
response = client.beta.messages.create(
    betas=["compact-2026-01-12"],
    model="claude-opus-5-6",
    max_tokens=16000,
    messages=messages,
    context_management={
        "edits": [
            {
                "type": "compact_20260112",
                "trigger": {"type": "input_tokens", "value": 100000},
            }
        ]
    },
)
messages.append({"role": "assistant", "content": response.content})
```

The trigger here is 100,000 input tokens. Storing the whole `response.content`, rather than only its text, means that any `compaction` block carrying the summary stays in your history automatically.